**Q: Cache writes spiked after I changed the request's effort setting mid-chat. Expected?**

If the change was top-level, that matches what Anthropic measured on the Messages API on October 20, 2026. The test used a cached conversation of about 101,000 tokens on Claude Fable 5.1, Claude Opus 5.5, Claude Sonnet 5.5, and Claude Haiku 5.5, with adaptive thinking, no tools, and the 5-minute prompt cache. A top-level effort change read only the 20,000-token system prompt, which had its own cache breakpoint, and wrote the other 81,000 tokens. A per-message effort change read all 101,000 tokens and wrote none, the same as an unchanged request. To shift effort partway through a cached conversation, the per-message form is the one that kept the cache.